**Creating, listing, updating and deleting channel mention groups in Zoom Team Chat**

To create a mention group in a Zoom Team Chat channel, send a POST to the channel's mention group path, and to list the existing groups, send a GET to the same path:

```
/chat/channels/{channelId}/mention_group
```

Changing or deleting one group needs its ID as well, with PATCH or DELETE:

```
/chat/channels/{channelId}/mention_group/{mentionGroupId}
```

In the endpoint inventory of the Zoom plugin (anthropics/knowledge-work-plugins), the operation IDs for create, list, update and delete are `createChannelMentionGroup`, `getChannelMentionGroup`, `updateChannelMentionGroup` and `deleteAChannelMentionGroup`.